The sales team at a logistics company kept asking Claude for presentation outlines and then rebuilding each one by hand in another program. Their administrator, who runs Claude Desktop as a third-party (3P) deployment, wanted the decks made and adjusted in one place.

Design and Slides fits this need. Claude Desktop v7.37095.0 (2026-11-24) added both as beta features for third-party deployments, letting people make designs and slide decks with Claude and edit them in the app. Both were off by default.

Turning them on takes `artifactsEnabled` plus at least one more key:

- For slide decks, set `artifactsEnabled` and `artifactsSlidesEnabled`.
- For designs, set `artifactsEnabled` and `artifactsDesignEnabled`.
- For both, set all three keys.

The sales team needed only decks, so the administrator set `artifactsEnabled` and `artifactsSlidesEnabled`.